Because humans love stories, a research project can be presented as one. It opens with a setting that gives background and frames the problem, states the problem, introduces a new idea or approach, shows iteration, and concludes with what was learned and/or what has become possible, all carried by authentic enthusiasm. These six elements come from the Bio-Research plugin's scientific-problem-selection skill, where Skill 8, Integration and Synthesis, sums them up in the core principle "Tell a compelling story with your choices."